An article that the Claude API's web fetch server tool retrieves arrives several levels deep. Working outward, the text is the `data` string of a `source` object shaped like `{"type": "text", "media_type": "text/plain", "data": "..."}`. That source belongs to a `document`, and the document sits beside the page's `url` in an object of type `web_fetch_result`. The outermost layer names the originating `server_tool_use` call through a `tool_use_id` that starts with `srvtoolu_`. This outer block is the `web_fetch_tool_result`.

```json
{
  "type": "web_fetch_tool_result",
  "tool_use_id": "srvtoolu_01HxbWnMRmbWyMfUtJKC45rA",
  "content": {
    "type": "web_fetch_result",
    "url": "https://example.com/article",
    "content": {
      "type": "document",
      "source": {
        "type": "text",
        "media_type": "text/plain",
        "data": "Full text content of the article..."
      }
    }
  }
}
```